When a Model Context Protocol (MCP) extension welcomes real usage but can still break compatibility, implementers can expect those breaks to be rare and documented. Only an Extension Maintainer, a listed maintainer of the extension's repository, needs to approve them. Such an extension has passed an Extensions Track SEP and keeps its specification at `specification/beta/<name>` inside an `ext-<area>` repository. SEP-3392, created on 2026-09-25 and preserved at Final status as the accepted design, names this stage Beta.